Open, list, iterate: that sequence reconnects a Java client to a running Claude Managed Agents session. Opening happens first so that the stream is already buffering while the history is read. In the beta API of the Anthropic Java SDK, the opening call is `streamStreaming(session.id())`, placed in try-with-resources, and the history call is `list(session.id()).autoPager()`. Only after the history loop ends does the code consume the stream.

```java
try (var stream = client.beta().sessions().events().streamStreaming(session.id())) {
    // Stream is open and buffering. List history before tailing live.
    for (var past : client.beta().sessions().events().list(session.id()).autoPager()) {
        // collect ids for deduplication
    }
    for (var event : stream) { // needs Java SDK 3.3.0+
        // tail live events
    }
}
```